**Verdicts on a file frame in Inference hooks**

A file frame is the request that Anthropic sends to an AI security server, your HTTPS verdict service, when file checks are on in Inference hooks. The feature is available only to Claude Enterprise organizations. The server replies with the same verdict body that other frames take. An `action` of `allow` lets the file proceed. An `action` of `deny` refuses that upload, so Anthropic doesn't store the file or pass that copy to Claude. A deny might not stop text that the app reads itself and sends with the message.